**Is there a reference for human-in-the-loop command approval in a chat UI on Managed Agents?**

See the spreadsheet analyst quickstart, which pairs Claude Managed Agents (beta) with the assistant-ui chat framework. Every bash command in that app renders an inline Allow/Deny gate before it runs, so the person in the chat decides whether the command goes ahead. The gate is part of a full, runnable application in which assistant-ui draws the chat while a managed session runs the agent loop server-side and executes tools in a sandbox. Find it at `managed-agents/assistant-ui` in the `anthropics/claude-quickstarts` repository on GitHub.